When the beta Anthropic Terraform provider is set up for the Claude API, someone has to find the value for `organization_id`. That value has the form of a UUID. A person working in a browser can copy it from Organization settings in the Claude Console. A person at a terminal who has already logged in with the Anthropic CLI gets the same UUID by running this command:

```bash
ant auth status
```